**No guarantee that Claude's report reaches the application**

During async tool calls in the Claude API, Claude remains able to write text and follow it with a call to the `wait` tool, so a reply or report may not reach the application. Two measures improve the odds without removing the possibility. One is answering wait calls with the recommended text, a measure that does less for Claude Fable 5 than for other models. The other is giving Claude a tool for messaging the user, known as a send-to-user tool.